A presentation designer inspecting her firm's template with Python prints a slide's width and wants the value in inches, so she can compare it with the measurements she works in. The ppt-template-creator skill in Anthropic's anthropics/financial-services repository does this conversion in its python-pptx analysis code by dividing by 914400. The same divisor applies to the slide size and to every placeholder's position and size:

```python
print(f"Dimensions: {prs.slide_width/914400:.2f}\" x {prs.slide_height/914400:.2f}\"")

left = ph.left / 914400
top = ph.top / 914400
width = ph.width / 914400
height = ph.height / 914400
```

Here `prs` is the opened `Presentation` and `ph` is a placeholder on a layout. The skill's code comment stresses extracting exact positions in inches, and it prints them to two decimal places.